**Q: New to Claude Code's self-hosted Agent Proxy. If someone saves a secret in our organization's settings, will the proxy use it? Can I turn that off?**

It will by default. The self-hosted Agent Proxy accepts the secrets and tokens that Anthropic sends from credentials saved in your organization's settings.

To refuse them, set this variable in the proxy's environment:

```
SELF_HOSTED_AGENT_PROXY_ACCEPT_INLINE_SECRETS=false
```

The variable controls what goes through that proxy, not what is stored. With it at `false`, Anthropic still stores whatever you save in your organization's settings. Credentials that use a secret reference, meaning they hold only `secret:<id>` and point to an entry in the proxy's own secrets file, keep working.